The platform team at a game studio lives in the AWS CLI. Every developer already has AWS CLI v2 and a `~/.aws/config` file that IT pushes. Their administrator, Kenji, doesn't want to hand out a shared key for Claude. He wants the app to reuse the kind of AWS login that the developers know.

Claude Desktop on 3P with Amazon Bedrock supports this through `inferenceBedrockProfile`, labeled **AWS profile name**. The key is a string, available since version 1.2581.0, and it sets the AWS named profile that the app uses for inference credentials. In the in-app configuration window, Kenji sets **Inference provider** to **Bedrock**, picks **Cloud vendor profile** as the credential kind, and enters the profile's name, `claude-desktop`. This approach gives per-user identity in CloudTrail, and the app runs `aws sso login` for the user when the session expires.